`/modernize-flp-sandbox` is a command in the UI5 Modernization plugin, which is listed in the claude.com marketplace as a toolkit for SAPUI5 and OpenUI5 applications. It modernizes FLP (Fiori launchpad) Sandbox configurations, and the listing says to use it separately. The full five-phase workflow has a different command, `/modernize-ui5-app`.

```
/modernize-flp-sandbox
```